**Q: Do I need to stop and search the Legal Builder Hub to learn whether a community skill exists for what I'm doing, or can it tell me as I work?**

It can check while you work. The Legal Builder Hub plugin in Anthropic's claude-for-legal repository includes a skill called related-skills-surfacer, which runs inside other plugins. While you are doing a task, it checks whether the community has a relevant skill. You can also invoke it directly to get suggestions based on what you've been doing:

```
/legal-builder-hub:related-skills-surfacer
```

Each time that command runs, the hub re-reads your practice profile, so changes to your practice type, industry, or watched registries sharpen its later suggestions.